One response from the Compliance API Activity Feed may leave the newest activities unread. When you pass a saved cursor as `before_id`, the page you receive is the one next to that cursor, and further requests advance toward the present. Whatever lies between the page's `first_id` and the current moment remains outstanding. The field that tells you whether to continue is `has_more`: keep requesting while it is `true`, and write the cursor to storage only after it turns `false`.